Operations staff at a ticket-resale marketplace set `ANTHROPIC_BASE_URL` on each server, while the Java service that writes event blurbs with Claude obtains its key from its own configuration at startup. The developer assumed that the client had to be set up entirely one way or the other, and began copying environment values across by hand.

The Anthropic Java SDK allows both in a single builder chain. Calling `.fromEnv()` on the builder configures it from system properties or environment variables, and explicit options such as `.apiKey()` follow:

```java
AnthropicClient client = AnthropicOkHttpClient.builder()
    .fromEnv()
    .apiKey("my-anthropic-api-key")
    .build();
```

In this deployment, the base URL arrives from the environment and the key from code, with the real value replacing the placeholder string. `.fromEnv()` uses the `anthropic.apiKey`, `anthropic.authToken` and `anthropic.baseUrl` properties, or the `ANTHROPIC_API_KEY`, `ANTHROPIC_AUTH_TOKEN` and `ANTHROPIC_BASE_URL` variables.